Domain capture is the mechanism in Anthropic's Claude for Teachers that moves existing teacher users into a school or district's centrally managed account. It applies to teachers who already verified for Claude for Teachers on that school or district's domain. It is part of the Enterprise offering that became available to U.S. K-12 schools and districts on August 28, 2026.